A climbing gym in Philadelphia closes its booking desk in the evening and wants a Claude agent to lay out tomorrow's class roster at 8:00 PM. The developer's first draft converts that time to UTC, which would land an hour off for part of the year.

No conversion is needed with a scheduled deployment, the Claude Managed Agents feature (beta) that starts agent sessions on a cron schedule. The `schedule` takes an IANA `timezone` identifier and matches the literal wall clock there:

```json
{"type": "cron", "expression": "0 20 * * *", "timezone": "America/New_York"}
```

This stays at 8:00 PM local time under both EST and EDT. A West Coast branch would use `"America/Los_Angeles"`.

Literal matching has two exceptions. A time that doesn't exist on a spring-forward day, such as 2 AM, is not triggered. A time that occurs twice on a fall-back day fires twice.